**From a user's question to Claude's final answer with a tool**

Answering a question with a function call takes two trips to the Claude API. On the first, the application sends the user's message and the tool schema (the JSON description of the function), and Claude replies with a text block and a tool use block that specifies the call. The application next extracts the tool information and runs the real function. On the second trip, it sends the function's result plus the complete conversation history, and Claude returns its final response. These five steps of sending, receiving, executing, sending again and receiving again make up the complete tool usage flow.